Wiz Red Agent, which is powered by Claude Opus, was running continuous pentesting (penetration testing) in customer production across more than 150,000 production assets a week as of Anthropic's May 21, 2026 article. Wiz reported that it was surfacing thousands of validated high- and critical-severity findings weekly with zero false positives. Each finding was validated with proof of exploitability and with business context from the Wiz Security Graph.